`issuer_id` and `issuer_name` both identify the issuer of a federation rule in the object returned by the Claude API's beta Update Federation Rule endpoint. A federation rule is the authorization rule binding an external OIDC identity to Anthropic. The `issuer_id` value is immutable, so no update request can change it. `POST /v1/organizations/federation_rules/{federation_rule_id}` must be called with an OAuth access token carrying the `org:admin` scope, because Admin API keys are not accepted.

```json
{
  "issuer_id": "issuer_id",
  "issuer_name": "issuer_name"
}
```